**Q: We're setting up a self-hosted Managed Agents worker on Claude Platform on AWS. Where do I get the environment key, and does anything else differ there?**

You don't use an environment key on that platform. On Claude Platform on AWS, the worker for a `self_hosted` Claude Managed Agents environment (the process on your infrastructure that executes the agent's tools) authenticates with IAM instead.

A second difference affects design: sessions there can't attach memory stores. If your plan for the self-hosted agent assumed a memory store attached to each session, that part won't work on Claude Platform on AWS and needs rethinking before you build. Setup notes written around an environment key should be changed to IAM authentication for this worker.